Where does the import come from? A TypeScript developer on a comic-lettering tool wants a small service that picks up agent jobs and starts one container per job, and cannot find the class that hands out the work.

For self-hosted Claude Managed Agents, that class is `WorkPoller`, and it sits among the TypeScript SDK's beta helpers:

```typescript
import { WorkPoller } from "@anthropic-ai/sdk/helpers/beta/environments";

const poller = new WorkPoller({
  client,
  environmentId,
  environmentKey,
  autoStop: false,
});
```

The service starts a fresh container for each `work` item that the poller yields, skipping items whose `work.data.type` is not `"session"`. `autoStop` decides whether a stop signal is posted after the iterator exits, and it is `false` here because the launched container makes the stop call. `environmentKey` stays in the service. The container authenticates with `ANTHROPIC_WORK_SECRET`, which is enough on its own from TypeScript SDK 0.125.0.